**Reading annotations on a Synapse file through Claude**

*Can Claude pull the annotations on a Synapse file? What about custom fields on a dataset?*

Both are supported. The Synapse.org connector lets Claude retrieve custom metadata for entities in Synapse, such as files and datasets. For a file, ask something like "What are the annotations and metadata for file syn4553239?" For a dataset, try "Show me the custom metadata fields for dataset syn66364675." The codes beginning with syn in those prompts are Synapse identifiers for the items. Retrieval is governed by each project's access controls, and some data need approval from Synapse's governance team before access.